**Q: I'm reading how prospect intake in Claude for Financial Advisors handles connector status. Am I right that `connected: true` doesn't necessarily mean the tool is usable in my current chat?**

You're right. When `ListConnectors` returns entries, the prospect-intake skill tells Claude to read `enabledInChat`, not `connected`. An entry can carry this combination:

```
connected: true
enabledInChat: false
```

That means the connector is authenticated but switched off for this chat. The skill has Claude tell the advisor they can enable it in the chat, and Claude should not report it as unconnected. The skill covers one more case: if `connected` is missing or `null`, the status is unknown, which is different from disconnected.